**Reading status and error code together in the Claude Tag API**

An HTTP status narrows down a failure in the Claude Tag API, but several causes can share one status. In that case the response can carry a code in `error.details.error_code`. The API is in beta, is limited to Claude Enterprise organizations, and needs the header `anthropic-beta: experimental-claude-tag-2026-10-21`.

Consider requests that change a Bundle's domain entries, which allow or block hosts. The error messages refer to these entries as "Bundle Domains", so a message that mentions a Bundle Domain is about a domain entry. Errors in this family have status `400`, with a single exception: `domain_already_exists` has status `409`.

That conflict arises when another entry in the same Bundle has an identical `match` and `action`. The C# and Go SDKs spell the fields `Match` and `Action`, and the Rust SDK names the first one `request_match`. The comparison ignores the order of the lists inside `match`, so rearranging them doesn't produce a distinct entry. The response identifies the other entry in `error.details.domain_id`.

Requests that change a Bundle's credentials show why the code matters as much as the status. A `400` with `credential_limit_exceeded` carries the message "the bundle holds as many credentials as it can". The Bundle has reached its credential limit, and the way forward is to remove a credential or to choose a different Bundle.

A `503` with `create_outcome_unknown` reports uncertainty, not a refusal. The API was unable to confirm that the new credential was added, so it might be stored and it might not. The right response is to send the same request again, and doing so creates no duplicate.